A construction firm's temporary bid team has finished its work, and the admin, Samir, wants to clear it from the list. He hesitates, worried that its members might be dropped from the company's Claude Enterprise organization or that the custom role he built for them might vanish.

Deleting the group does neither. In Organization settings > Groups, he clicks the menu button to the right of the group and selects "Delete." The custom roles assigned to the group aren't affected, and nobody is removed from the organization.

Projects are what Samir should check first. Deletion removes the group's access to any projects shared with it, and members lose those projects unless they have access another way. Had the group been synced from an identity provider via SCIM, he couldn't delete it in Claude at all.